Exercising a newly added tool or route without spending tokens calls for unit tests with a scripted model, according to the runbook of the single-agent-loop-kit support-desk example. An offline eval run cannot do that job. After a change, such a run confirms the existing paths and nothing more, because the model behind it matches keywords against rules made for the app in its shipped form and never picks what the change introduced. That model is the example's offline stand-in, selected with `KIT_MODEL=fake`.